**Letting a Python Lambda function authenticate with its AWS identity**

Authenticating to the Claude API from AWS through Workload Identity Federation takes a function that returns an STS token string, plus the federation IDs:

```python
import os

import anthropic
import boto3
from anthropic import WorkloadIdentityCredentials


def get_sts_web_identity_token() -> str:
    sts = boto3.client("sts", region_name="us-east-1")
    resp = sts.get_web_identity_token(
        Audience=["https://api.anthropic.com"],
        SigningAlgorithm="RS256",
        DurationSeconds=300,
    )
    return resp["WebIdentityToken"]


client = anthropic.Anthropic(
    credentials=WorkloadIdentityCredentials(
        identity_token_provider=get_sts_web_identity_token,
        federation_rule_id=os.environ["ANTHROPIC_FEDERATION_RULE_ID"],
        organization_id=os.environ["ANTHROPIC_ORGANIZATION_ID"],
        service_account_id=os.environ["ANTHROPIC_SERVICE_ACCOUNT_ID"],
        workspace_id=os.environ.get("ANTHROPIC_WORKSPACE_ID"),
    ),
)
```

Only the workspace ID is fetched with `.get(...)`; the rule, organization and service account IDs use bracket lookup. The object bundling them in the Anthropic Python SDK is `WorkloadIdentityCredentials`.